A developer who wants to read the prompt behind Claude Fable 5 on claude.ai and the Claude apps can do so, because Anthropic publishes that text. The place to look is the release notes area of the Claude Platform documentation. There, the system prompts overview has an anchor for this model, `#claude-fable-5`, which leads to the system prompt used on those surfaces.